**Q: Our team was about to scope a custom orchestration layer for summarizing history, pruning tool output and saving notes for our Claude agent. Do we have to build all of that ourselves?**

You can skip the orchestration infrastructure, because Anthropic's API has first-party implementations of all three strategies:

- **Server-side compaction** distills a long conversation into a high-fidelity summary.
- **Context editing** includes tool-result clearing, which drops old, re-fetchable tool results while keeping the record of each call.
- **The memory tool** supports note-taking to persistent external storage across tasks and sessions.

Some work remains on your side. The Claude Cookbook on context engineering (published March 20, 2026) has developers serialize the compaction block back, implement a file-backed memory handler, and test clearing configurations against their own tool-use pattern.